`header_names` is a read-only attribute, a list of strings, on the `anthropic_telemetry_destination` data source in Anthropic's Terraform provider. It gives the names of the request headers registered for an OpenTelemetry destination, which are the headers sent with every delivery to it. Only the names appear. Header values are write-only and are never returned, so the data source cannot show them.